The MCP Enterprise Interest Group finalizes its recommendations to Model Context Protocol Working Groups through lazy consensus among participants. A recommendation is posted on GitHub for a 7-day review period, and it is considered approved if no objections are raised. The group's facilitators are then responsible for packaging approved recommendations and delivering them to the relevant Working Group or Interest Group.